**Q: Is the handshake for linking a customer's Claude organization something proprietary, or a standard I'd recognize?**

It's a standard one: the OAuth authorization code flow with PKCE. Linked billing, the Claude Platform OAuth feature that lets customers pay for Claude usage through their own organization, uses it to create the connection between their organization and your OAuth app. Your back end redirects the browser to the approval page on `auth.claude.com`, a user with the Admin or Billing role approves, the browser returns with a one-time code, and your back end trades the code for the connection ID and OAuth tokens.

Claude Platform OAuth is in beta, so specific endpoints and parameters can change.